Halfway through building a currency helper on Claude, Noor has the exchange rate arriving on her server. Her prototype prints the raw number on screen, so a user who asked what 200 euros comes to in yen sees only a bare rate.

She has stopped one step short in tool use, the feature through which Claude requests and receives fresh outside data. The last of its four steps is the final response: the application sends the retrieved data back to Claude, and Claude generates a complete response using both the original question and the fresh data. Noor's application should return the fetched rate to Claude instead of showing it directly. Claude then has the user's question about 200 euros and the current rate together, and it writes a full answer from the two.